**I have a URL policy and request interception. Why bother with network rules too?**

*Seems like a third layer of the same thing for my Claude browser agent.*

Each of your two layers leaves a gap. With the browser toolset in the Anthropic Python and TypeScript SDKs (beta), request interception is your driver checking requests before they go out, and it can't see all the requests the browser makes. The URL policy, the function that approves or refuses `navigate` URLs, works on the URL and has no view of where a hostname actually resolves. An egress policy, meaning outbound rules that the network of the browser's container enforces, closes both gaps. The SDK doesn't apply this one for you: it belongs to your deployment.